**`notifications/events/terminated` and the `terminated` envelope after removal or a breaking change**

`notifications/events/terminated` ends a subscription on a push stream, and a `terminated` envelope does the same job for a webhook subscription. Both are termination signals in the Model Context Protocol (MCP) Events extension (SEP-3415, Final, created 2026-10-05). A server SHOULD send them to existing subscriptions when it stops offering an event type, or when it changes the type's `inputSchema` or `payloadSchema` incompatibly in place, since those subscriptions no longer hold a valid contract. There is a firm limit: purely additive changes MUST NOT terminate subscriptions.